A beekeeping co-op's volunteer programmer wants an agent's hive-data cleanup to happen on the co-op's server. He needs somewhere to send the jobs and a credential that lets the server pick them up.

Claude Managed Agents (beta) provides both through a self-hosted environment, a work queue served by a worker process on his server. The Python SDK creates one:

```python
client = anthropic.Anthropic()

environment = client.beta.environments.create(
    name="self-hosted", config={"type": "self_hosted"}
)
print(environment.id)
```

The Claude Console offers the same result: open `platform.claude.com/environments`, click **Create environment**, and select **Self-hosted** under **Hosting**.

The credential is the environment key, which authenticates the worker to its queue on the Claude API. Whichever route created the environment, the key can be generated only in the Console, by opening the environment and clicking **Generate environment key**.